Every fresh tab in a museum's kiosk-testing browser starts blank and then jumps to the visitor portal. Should the agent's executor wait and report the portal address to `claude-opus-5-6`?

It should report where the tab began. With the browser use tool (`browser_toolset_20260801`), Claude calls `new_tab` with an empty `input`. The executor opens the tab, makes it active, and returns a `browser_state` block with all open tabs plus exactly one `tab_opened` state change matching the `active: true` entry:

```json
{
  "type": "tool_result",
  "tool_use_id": "toolu_01WvHSbQVV9j5nWGvTmk4vNL",
  "toolset_name": "browser",
  "content": [
    {
      "type": "browser_state",
      "tabs": [
        { "tab_id": "tab-1", "title": "Exhibits", "url": "https://example.com/exhibits" },
        { "tab_id": "tab-2", "title": "Hours", "url": "https://example.com/hours" },
        { "tab_id": "tab-3", "title": "", "url": "about:blank", "active": true }
      ],
      "state_changes": [{ "type": "tab_opened", "tab_id": "tab-3" }]
    }
  ]
}
```

The URL is the one the tab was opened at, `about:blank` here, and not a later redirect target. Subsequent results report whatever URL the tab has by then.